**Q: I passed exactly one file to `ant apply`, yet the plan lists several resources. Bug?**

That's expected. The Anthropic CLI's `ant apply` (`ant` 2.18.0 or later, for Claude Managed Agents resources) reaches beyond its arguments in two ways.

First, it follows references. Pass a deployment that points to an agent file and an environment file, and those get applied too, in dependency order, with their IDs filled in.

Second, the plan covers whatever `claude-lock.json` already tracks. That file records the ID of each resource applied earlier.

A plan can therefore create or change resources that you never named. Preview it without changing anything:

```sh
ant apply --dry-run -v deployments/nightly.md
```

A coding agent that sees changes to something it didn't write should stop and ask the user.